**Choosing who sees a new workspace on a Team plan**

Tomasz leads marketing at a company on Claude's Team plan. He is setting up two workspaces: a brand style guide that any colleague should be able to use, and an early campaign draft meant for just him and two designers.

Both are Claude projects, and on Team and Enterprise plans the creator picks a visibility setting while creating each one.

- **Keep it private** limits viewing and use to the creator and the members they invite. This suits the campaign draft.
- **Share with your broader organization** lets everyone in the organization view and use the project, which suits the style guide. It applies only where administrators have enabled it.

Tomasz goes to claude.ai/projects, clicks "+ New Project," enters a name and description, and then selects the matching visibility option for each project.